Branching on which variant a Claude API response value holds means converting the Anthropic Go SDK's flattened union struct into a concrete type. One way is the method named for the variant, written generically as `.AsFooVariant()`. To handle several variants at once, a type switch with a `default` case for unexpected types fits better, as with the content blocks of a message below. The switch runs on `.AsAny()`, where the union provides it.

```go
for _, block := range message.Content {
	switch variant := block.AsAny().(type) {
	case anthropic.TextBlock:
		fmt.Println(variant.Text)
	default:
		fmt.Println("not a text block")
	}
}
```